**Matching Claude's theme from a React widget**

In React, an MCP App can take on Claude's theme, CSS variables and fonts, and have them applied again after each `hostcontextchanged` update, with one hook call: `useHostStyles(app, app?.getHostContext())`. The `app` argument is a connected `App` instance, which `useApp` creates from `appInfo` (name and version) and `capabilities`. Both hooks are imported from `@modelcontextprotocol/ext-apps/react` and called inside the component.

```tsx
import { useApp, useHostStyles } from "@modelcontextprotocol/ext-apps/react";

function Widget() {
  const { app } = useApp({ appInfo: { name: "my-app", version: "1.0.0" }, capabilities: {} });
  useHostStyles(app, app?.getHostContext());
  return <div className="card">…</div>;
}
```